**Q: I see two input-token limit types for workspaces with nearly the same name. What's the difference?**

They differ in how they treat cache reads, meaning input tokens read from the cache. In the Claude API's Set Workspace Rate Limits endpoint (`POST /v1/organizations/workspaces/{workspace_id}/rate_limits/{rate_limit_id}`), the limiter type `input_tokens_per_minute` counts every input token, cache reads included. The type `input_tokens_per_minute_cache_aware` does not count cache reads.

On current models, the organization's input-token limit usually has the `input_tokens_per_minute_cache_aware` type. A workspace limit of that type therefore usually counts tokens the way the organization's limit does. A workspace limit of either type applies alongside the organization's limit and does not replace it.